**Edits that reach all 12 claude-for-legal plugins**

All 12 plugins in Anthropic's claude-for-legal repository are affected when a user changes the company name, industry, jurisdictions, practice setting or stage. Those values are shared, so the edit goes to `~/.claude/plugins/config/claude-for-legal/company-profile.md`, and the user should be told how far it reaches. The instruction to write shared changes to that file and to give this notice is part of the `customize` skill in the employment-legal plugin, run as `/employment-legal:customize`.